Before Task 5 (Report Assembly) of the initiating-coverage skill begins, an input check examines the company research produced in Task 1. It confirms that the research document exists at 6-8K words and that management bios of 300-400 words each cover 3-4 executives. It also looks for a competitive analysis of 5-10 competitors and a risk assessment of 8-12 risks. The skill belongs to the equity-research plugin in Anthropic's anthropics/financial-services repository, and a failed check means stopping to complete the missing task first.